**Where's the log of files a user downloaded from an SSH host in Claude Desktop?**

There isn't one. Neither Claude Desktop's logs nor its telemetry keep a list of the files downloaded from a remote host. The closest record is `ssh.log`, in the logs directory on the user's device. It names the hosts that Claude Desktop connects to. When `remoteFileDownloads`, the key that controls which files users can download, is set to `all`, `ssh.log` also records the size and duration of each copy. That tells you which hosts were contacted and how large the copies were, but not which files were taken.